Set `input_type` on every Voyage AI embedding call that serves a retrieval task, including RAG (retrieval-augmented generation). The value is `"document"` for text to be retrieved and `"query"` for the text being searched with. Do not leave the parameter out, and do not pass `input_type=None`. Marking the text's role can yield better dense vector representations, which can raise retrieval quality. With the `voyageai` Python package:

```python
import voyageai

vo = voyageai.Client()
docs = vo.embed(["Rivers provide water and habitat."], model="voyage-4", input_type="document")
q = vo.embed(["What do rivers provide?"], model="voyage-4", input_type="query")
```